**Which organizations can use the RBAC Groups API?**

*I assumed any organization with a Claude API key could manage RBAC Groups by API. We're not on Enterprise. Can I still call Update RBAC Group?*

No. The RBAC Groups API in the Claude API is available to Claude Enterprise organizations only, and that limit includes the Update RBAC Group endpoint (`POST /v1/organizations/rbac_groups/{rbac_group_id}`), the beta call that changes a group's name. Holding an API key is not the deciding factor; the organization has to be a Claude Enterprise organization. Enterprise organizations face one further restriction: groups that an identity provider provisioned, marked with source type `"scim"`, cannot be modified via the API.